When the `Write`, `Edit`, and `NotebookEdit` tools in Claude Code should turn down any path beyond the working directories, no matter which permission mode the session uses, the setting to reach for is `permissions.blockWritesOutsideWorkingDirectories`. Some of Claude Code's own files are excepted from the refusal. A user, project, or local settings file can carry the key, and so can the managed settings that an organization deploys.